`GH_TOKEN` is the environment variable that supplies a token to the GitHub CLI, `gh`. In a Claude Code session behind the self-hosted Agent Proxy (public beta), setting it doesn't give `gh` access to GitHub. The proxy removes the session's `Authorization` header from requests to github.com and its subdomains, so the token never reaches GitHub. Access to the REST API comes from a saved credential that the proxy sends instead.